Expiration, set on a Claude Files API upload and reported as `expires_at`, manages a file's lifecycle without guaranteeing deletion at that moment. When the time arrives, the API stops serving the content and frees the space in your storage quota. Anthropic may still retain the underlying content for a limited period for safety review before deleting it permanently, and the metadata stays visible for up to 30 days. `DELETE /v1/files/{file_id}` deletes a file ahead of its scheduled expiration.